A company that serves Claude to its own end users cannot obtain Anthropic's human-access audit record simply by asking, because the request route is not offered for platform deployments. Another path exists: the feature can turn on when a customer-managed key is attached. The company's Anthropic account representative is the contact for discussing how its use case relates to this feature, Access Transparency.